Hana runs a two-person game studio and used plan mode in Claude Code, where Claude reads the code and proposes a plan without editing source files, before reworking her save system. She glanced at the plan's first lines and let Claude go ahead. An hour later she discovered that old save files had never been considered, and she spent the evening cleaning up.

A plan from plan mode is meant to be read in full, not skimmed. The more thorough the plan is, the fewer surprises appear once Claude starts executing. When something is off or missing, Hana can ask Claude to add it where she wants it, for instance, "Add a step for loading old save files before the format change." Iterating on the plan this way is much faster than letting Claude run, hoping for the best, and repairing the result afterward.